An equity research associate has added his own summary line to a company model and wonders whether it should stand out, since it does not appear in the style list he was given.

According to the formatting reference of the 3-statement-model skill in Anthropic's anthropics/financial-services repository, it should. All total and subtotal rows must use bold font for their numerical values. The stated purpose is to distinguish aggregated figures clearly from individual line items. The reference names specific rows for the Income Statement, Balance Sheet and Cash Flow Statement tabs, but it notes that the list is non-exhaustive. Bold formatting applies to any row that represents a total, subtotal or summary calculation anywhere across the model.

His new line is a summary calculation, so he sets its numbers in bold.